# Decision guide: which SRE agent experiment answers your question?

The SRE / Incident Response Agent breakout in Anthropic's `agent-sdk-workshop` repository has you build an on-call assistant for a mock incident on a checkout service. Some of its suggested experiments change the agent's components, and others change the system prompt. Whichever you pick, the breakout starts the same way, from the repository root:

```bash
./workshop breakout sre-agent
```

**If you want to know what keeps the agent orderly on a runbook,** change the component selection. A runbook is a written response procedure with steps. Take out `procedure_runner` and watch whether the agent continues to go through those steps systematically or begins skipping around.

**If you want to know how much a fixed format contributes to clarity,** edit the system prompt. The starter version includes a structured output template made of IMPACT, TIMELINE, HYPOTHESIS and NEXT STEPS. Delete the template and judge whether the reports become muddier.

**If you want to know how sure the agent is of its hypothesis,** add the suggested calibration instruction to the system prompt:

```text
State confidence as high/medium/low and say what evidence would change your mind.
```

It requests two things, a confidence level on a three-point scale and the evidence that would alter the agent's view.

The first two experiments remove something that the breakout starts with, while the third adds a new instruction. The two removals are posed as open questions, so their answers come from running the agent and reading what it produces.